Adding a communication-style addendum, a passage of writing guidance in the prompt, mitigates readability problems that Claude Fable 5 can show in extended or agentic conversations with many tool calls and a large working context. Those problems include dense arrow-chain shorthand, deep implementation detail, mentions of thinking the user never saw, and overly technical phrasing. The addendum opens by distinguishing two audiences:

```text
Terse shorthand is fine between tool calls. Your final summary is different: it's for a reader who didn't see any of that.
```